**Two values that every tunnel deployment copies down**

Manual credentials or programmatic access, the choice does not change two of the inputs for deploying an MCP tunnel (research preview on Claude Platform). The first is a domain such as `abcd1234.tunnel.anthropic.com`, which becomes the proxy's `tunnel_domain` and must appear in the server certificate's SAN (subject alternative name). The second starts with `tnl_` and is the tunnel ID. Read both from the tunnel detail page in the Claude Console.